Up to 1,000 workspaces, and no more, fit on the list that an `include` or `exclude` telemetry destination keeps in the Claude API. A telemetry destination is an OpenTelemetry destination that the organization registers through the beta Telemetry Destinations endpoints. For a small edit, a caller adds a single workspace or removes a single workspace. For a full change, an update request (`POST /v1/organizations/telemetry_destinations/{destination_id}`) replaces the entire list. The list in question is called the destination's workspace list.